**Q: Our security team runs its own AI security server. Can it approve or block Claude prompts before the model sees them?**

Inference hooks do this. They have been in beta for Claude Enterprise organizations since August 5, 2026. You point Claude at your organization's AI security server, and each governed prompt is held until the server returns an allow or deny verdict. Inference proceeds only after that step. Coverage spans claude.ai, Cowork, and Claude Code.

The hook requests are signed, and you can configure how failures are handled. Every denial is recorded in the compliance Activity Feed, which gives your team a place to review what was blocked.